**Refreshing a Claude billing token: resend the scope? Reuse the refresh token?**

*My OAuth helper repeats the original scope on refresh and keeps the same refresh token forever. Will that work with Claude Platform OAuth?*

Both habits need to change. In Claude Platform OAuth (beta), a refresh of a `billing:attribution` connection, which bills a customer's Claude organization, must omit `scope`; including it returns `invalid_scope`. Post to `https://auth.claude.com/v1/oauth/token` with the grant type, the token and your client authentication parameters:

```json
{
  "grant_type": "refresh_token",
  "refresh_token": "<current refresh token>",
  "client_id": "<your client ID>",
  "client_assertion_type": "urn:ietf:params:oauth:client-assertion-type:jwt-bearer",
  "client_assertion": "<JWT from your identity provider>"
}
```

A refresh token is good for one use. The billing connection's response carries a new `refresh_token` that takes the place of the one you sent, so store it for the next refresh.